On Claude Opus 4.7, high-resolution image input lifted the maximum image size on the long edge to 2,576 pixels, up from 1,568, when the model launched on April 16, 2026. The change improved performance on computer use, screenshot understanding, and document analysis. It takes effect automatically, with no beta header. One cost to plan for is token use: an image might take up to approximately 3x more image tokens than on prior models.